The `root-cause-capa` skill in Anthropic's Claude for Manufacturing plugin has a reference on time alignment, meaning the work of reconciling timestamps from different plant systems. The reference calls time alignment the skill's highest-risk failure mode and, alongside shift boundaries, the highest-risk correctness issue in the whole plugin. It reasons that getting the timeline right is most of the work in a root cause investigation, and that a wrong timeline yields a "spurious correlation stated confidently", which it judges worse than producing nothing.